A new EFS workspace on Claude Platform on AWS exists for a while before Enterprise Frontier Safeguards (EFS, beta) is active in it, if the organization has no Legacy Zero Data Retention (ZDR) arrangement. The workspace is created first, the bucket is added next, and EFS is turned on after that. During this interval, requests must not be sent to the workspace. Traffic can begin once EFS is on.